If you supplied the server certificate for a Claude Enterprise MCP tunnel install yourself, neither the Kubernetes secret command nor the `data/ca.crt` command is the way to print its certificate authority (CA) fingerprint. That holds on any deployment, Helm and Docker Compose alike. On release 3.0.0 or later, go to the directory containing the `ca.crt` whose CA signed the `tls.crt` deployed on the install (possibly an older CA than your latest), and use the "your own server certificate" command:

```bash
openssl x509 -in ca.crt -noout -fingerprint -sha256 | cut -d= -f2 | tr -d : | tr A-F a-f
```